**Q: My understanding is that if Capital IQ has little on a target's customers, the Corp Dev tear sheet still writes something about them by inference. True?**

True. When data is sparse, the S&P Global tear-sheet skill in Anthropic's financial-services repository tells Claude to write what can be inferred from the business description and the company's relationships.

The customer analysis in the Corporate Development (Corp Dev) tear sheet covers four topics. They are customer concentration, customer type (enterprise, SMB or consumer, where SMB means small and midsize businesses), contract structure (subscription, transactional or license) and geographic mix. Contract structure carries its own condition and is included only if known. The S&P Global plugin's README also says generated outputs are not guaranteed to be correct and should always be verified.